A newsroom archive tool lets editors pick a Claude model from a dropdown. Its answers must point back to archived stories, so the developer wants to list only models that can cite supplied articles.

The tool relies on search results, the stable Claude Platform feature in which `search_result` blocks carry your text with a source and title. These model IDs support it:

- Fable: `claude-fable-5-2`, `claude-fable-5-1`, `claude-fable-5`
- Mythos: `claude-mythos-5-2`, `claude-mythos-5-1`, `claude-mythos-5`, `claude-mythos-preview`
- Opus: `claude-opus-5-6`, `claude-opus-5-5`, `claude-opus-5`, `claude-opus-4-8`, `claude-opus-4-7`, `claude-opus-4-6`, `claude-opus-4-5-20251101`
- Sonnet: `claude-sonnet-5-6`, `claude-sonnet-5-5`, `claude-sonnet-5`, `claude-sonnet-4-6`
- Haiku: `claude-haiku-5-5`, `claude-haiku-4-5-20251001`

Two of the twenty IDs carry a date suffix, `claude-opus-4-5-20251101` and `claude-haiku-4-5-20251001`. Whichever model an editor selects, the blocks need `"citations": {"enabled": true}`, because citations are off by default.